Stating both when to invoke a Claude skill and when not to is the role of this frontmatter field:

```
description: "IF the user asks to query [the company]'s data warehouse for any
  [list of business domains] question — THEN invoke this skill. DO NOT invoke
  for [adjacent engineering tasks] or questions with no data-warehouse component."
```

Warehouse queries in the listed business domains trigger the skill, while adjacent engineering tasks and questions without a data-warehouse component do not. Above it sit `name: [warehouse-skill]` and `version: [x.y.z]`. These fields begin the placeholder skeleton of Anthropic's main warehouse skill, shared by its data team in June 2026 as a template not intended for verbatim copying.